After a bad deploy, an insurance broker's prompt screening service returns errors for a long stretch. Then its logs go quiet, although employees are still submitting requests to Claude. The on-call developer suspects lost traffic.

The pattern matches the circuit breaker in Inference hooks, the Claude Enterprise feature that consults an organization's AI security server for an allow or deny verdict before inference. Sustained failures attributable to that server trip the breaker. Anthropic then stops contacting the server and applies the organization's failure handling setting to every request.

That setting either blocks requests or lets them proceed without inspection. With the breaker tripped, every request gets that same outcome, so staff are either all blocked or all uninspected. The developer's task is to repair the server, because the breaker can reset automatically when the server returns verdicts again.